**The cost of a vague MCP tool description**

A tool described as below gets called for anything vaguely search-shaped, including things it can't do:

```
search_issues — Searches for issues.
```

That warning rests on the point that Claude has nothing but the description to read before it decides on a call. The remedy is a one-line, manpage-style entry with disambiguating hints, covering the tool's action, its return value and what it does not do, so that wrong-tool calls are prevented. The warning and the remedy are both from the `build-mcp-server` skill's tool-design reference in the `mcp-server-dev` plugin, which names the description "the contract".